**Two replies the ad-manager skill rejects, and what replaces them**

Anthropic's Small Business plugin (repository anthropics/knowledge-work-plugins) pairs bad and good sample responses in the gotchas file of its ad-manager skill. Two of those pairs are compared below. In the first, the bad reply reads too much into thin data. In the second, it undersells what can be done with an exported file.

| Situation | Rejected reply | Modeled reply |
|---|---|---|
| Cost per lead (spend divided by leads) spikes for one week | "Cost per lead jumped from USD 54 to USD 89 this week. Pause the campaign." | Compare the week with the account's average, note the few leads and the circumstances, call it normal swing, and take no action yet |
| The account has no ad connector linking Claude to the ad platform | "I can't access your ad account, so I can only do a limited review." | Offer to work from the owner's export and describe it as the "same analysis either way" |

In the first pair the skill treats pausing a campaign over a seven-day jump as an error. The good sample response puts USD 89 against a USD 54 average, then observes that the figure comes from "6 leads on a rainy week, which is inside normal swing for this account." Its conclusion for the moment is "Nothing to do yet." The dollar amounts and lead count are illustrative.

In the second pair the error lies in the framing. The skill instructs Claude not to announce that it lacks access and can give only a limited review. Claude should state that no connector exists on the account and move on to the owner's export as an equal route to the analysis.